**Q: What are the steps for cancelling a custom tool call that's in progress? Java client, but we have Go services too.**

There are two steps in a Claude Managed Agents session with async tools (beta, header `managed-agents-2026-04-01`), and they apply both when your time limit is reached and when a user asks to cancel.

First, stop the work in your own code. Second, send a `user.custom_tool_result` event with `is_error` set to `true`. That field is spelled `isError` in Java and PHP, and `IsError` in C# and Go.

The result's text should say two things: that you stopped the call, and whether you know the outcome. An example is "Stopped at the user's request. It is unknown whether the deploy completed."